A video-captioning service used to read its identity token from a file written by spiffe-helper. After the developer changed the code to fetch the token in-process, Claude API calls began failing with a `401` `authentication_error`, and the Claude Console's **Authentication events** tab showed `match_subject_prefix`.

The identity may have changed with the switch. In the file-based setup, Idira Secure Workload Access (SWA) identifies spiffe-helper itself. With a token provider, a function that fetches the JWT-SVID (SWA's short-lived identity JWT) from the SWA Agent, the Workload Identity Federation rule has to match the workload's own SPIFFE ID. That ID can differ from spiffe-helper's.

To fix it, check the `sub` claim of the JWT-SVID issued to the service. If `sub` is the workload's SPIFFE ID, update the rule's `subject_prefix` to match:

```json
"match": {
  "subject_prefix": "spiffe://prod.example.com/k8s-nodegroup/ns/my-namespace/sa/my-service-account",
  "audience": "https://api.anthropic.com"
}
```